A junior engineer named Lerato starts at a language school and gets her first ticket: add video lessons to the school's web app. She needs to know what to install and what line goes at the top of her file.

The Zoom plugin's zoom-meeting-sdk-web skill recommends npm for installing the Zoom Meeting SDK for Web. One package serves both integration options:

```bash
npm install @zoom/meetingsdk --save
```

The import line then depends on the view. Client View gives the full-page Zoom interface; Component View can be embedded in any container.

```javascript
// Client View
import { ZoomMtg } from '@zoom/meetingsdk';

// Component View
import ZoomMtgEmbedded from '@zoom/meetingsdk/embedded';
```

The first uses braces around `ZoomMtg`; the second has no braces and points to the `/embedded` path. A CDN install exists as well, but npm is the option marked as recommended.